`source = "anthropics/anthropic"` must be declared again in each Terraform module that uses the Anthropic provider (beta), not just in the root. The repeated entry omits `version`, since that constraint belongs in the root module:

```hcl
terraform {
  required_providers {
    anthropic = {
      source = "anthropics/anthropic"
    }
  }
}
```

A module missing this `required_providers` entry causes `terraform init` to try `hashicorp/anthropic` in its place and then stop.